**Q:** I've edited blogs for years and every style guide handles linking differently. How many links per piece does Anthropic's marketing plugin suggest, and to where?

**A:** The `content-creation` skill in the marketing plugin, from Anthropic's knowledge-work-plugins repository, gives two numbers in its on-page SEO checklist. It recommends 2-3 internal links, which point to related content on your own site. It also recommends 1-2 external links, and those should go to authoritative sources. These two items sit in the same checklist as the guidance on title tags, meta descriptions, URL slugs, headings and image alt text.